**Coverage of the Zoom Conference Room Connector API reference**

The Zoom Conference Room Connector (CRC) API, as inventoried by the Zoom plugin's `crc.md` reference in Anthropic's knowledge-work-plugins repository, has 20 endpoint operations. They use 9 path templates and are grouped under 5 tags, the labels by which the reference organizes its endpoint tables.

| Tag | Operations |
|---|---|
| Account | 2 |
| Api Connector | 7 |
| Cisco/Polycom Rooms | 5 |
| Participant | 1 |
| Room Template | 5 |